**View** on the Verification Portal's **Enterprise Frontier Safeguards** card means that your company has already applied for this beta feature. Open the application's page: **Finish setup**, if shown, takes you to the terms, and without it you wait for the decision. **Apply** on the card means that an application is still needed. An organization on Claude Models on Google Cloud (Anthropic managed) that can't open the portal, or whose lack of access fits none of these cases, should ask its Anthropic account team or contact support.